**Accepting a parent-organization invitation to a Claude artifact**

Invitations to colleagues in another organization under the same parent organization are in beta on Claude Enterprise plans. To accept one, the colleague signs in with an email address at a domain the company has verified, and to an organization under that same parent. Anyone with several organizations or a personal account switches to the right one first. Otherwise Claude shows "This invitation isn't available" or "Page not found." Commenting, editing, or opening a doc or sheet also requires Artifacts to be turned on in the colleague's own organization.